**`end_block_index` is exclusive; `start_block_index` is 0-based**

`end_block_index` marks the exclusive end of a cited range, so the block at that index isn't part of the citation. Its partner, `start_block_index`, is the 0-based index of the first cited block. Both refer to the `content` array of a `search_result` block and appear in `search_result_location` citations from the Claude Messages API. The end value is always greater than the start value. A citation of only the first block looks like this:

```json
{ "start_block_index": 0, "end_block_index": 1 }
```